To limit how long Claude Code keeps working toward a completion condition, write the limit into the condition's own wording. A clause about turns or time does this, and `or stop after 20 turns` is one example. The whole text, end state and stopping clause included, has to fit within 4,000 characters, which is the maximum length of a condition passed to `/goal`.